The case bucket in Enterprise Frontier Safeguards (EFS, in beta) receives a Claude workspace's Safety Cases and Transcripts, the readable copies of prompts and responses. You select it under **Safety Case and Transcript storage**. The Safety data bucket, selected under **Sealed Safety Data storage**, holds encrypted prompts, responses and model reasoning. When a workspace uses both settings, choose the same bucket for each. A different case bucket might not receive Transcripts and Safety Cases, even if the save succeeds.